When a state passes a new privacy law, the ICO issues new guidance or the CPPA finalizes regulations, an in-house privacy team needs to know what, if anything, it has to change. Answering that means comparing the new or changed requirement with what the company's privacy policy and practice currently cover, listing the gaps, and assigning each fix an owner and a date in a remediation plan. In Anthropic's claude-for-legal repository on GitHub, that job falls to reg-gap-analysis, a skill in the privacy-legal plugin.